**Q: Is it true that Claude handles contract upkeep for Cooke across 130 contracts?**

Yes, in a specific sense. At Cooke, the family-owned seafood company that runs contract management on Claude and monday.com together, Claude automates the reporting and data prep that keep lifecycle workflows accurate across 130 contracts. Anthropic's August 20, 2026 article on monday.com describes this as upkeep work that used to be tedious and manual. The automated part it names is the reporting and the preparation of data behind those contract lifecycle workflows. The figure of 130 refers to contracts; Cooke's project work with Claude covers a separate count of roughly 200 active and proposed projects.